**Enabling effort levels for a model on a self-hosted Managed Agents server**

When an agent names no effort level, its session on a self-hosted Claude Managed Agents server uses the model's default level. That default has to appear in the model's list of accepted levels, whose possible values are `low`, `medium`, `high`, `xhigh` and `max`. Marking a model as accepting effort means supplying the list if the model has no built-in levels, and supplying the default if it has none built in. In the model's `models.settings` entry, the default is `effort_default`, the list is `effort_levels`, and the switch is `effort_supported`.